**Runbook: getting a very large PDF through the Claude API**

Three separate ceilings can stop a big PDF in a Messages API request: bytes, pages and the context window. Check them in that order.

**1. Bytes.** Add up the whole request, including text and any other content beside the PDF. The first-party Claude API allows 128 MB per request, and other platforms can set a different size. To shrink the payload, upload the PDF with the Files API and reference it by `file_id`, where the platform supports that source. In the Python SDK the upload is:

```python
client = anthropic.Anthropic()

with open("/path/to/catalog.pdf", "rb") as f:
    file_upload = client.files.upload(file=("catalog.pdf", f, "application/pdf"))
```

The same route is recommended for a PDF that will be queried repeatedly, because one upload serves later requests.

**2. Pages.** Total the pages of every PDF in the request. The cap is 600, reduced to 100 when the request's context window is under 1M tokens. Two catalogs of 320 pages each come to 640 and exceed even the higher cap, so they need separate requests.

**3. Context window.** Small fonts over many pages, complex tables or heavy graphics make a PDF dense, and a dense file can fill the context window before the page cap is reached.

**If the request still fails.** A `file_id` is no guarantee: requests with large PDFs can fail under the page limit even through the Files API. Two remedies remain:

- Divide the document into sections and send them separately.
- Downsample the embedded images in a large file, which can help because each page is processed as an image.